Processing a whole set of brand guidelines in one pass, surfacing relevant brand insights, and keeping context across a conversation are three jobs that brand.ai's architecture divides up. The first relies on Claude's context window, which Anthropic's case study calls industry-leading without specifying a model version. The second and third each have their own retrieval system, and the two systems complement each other. Brand.ai built both retrieval systems around Claude for its brand management platform.